Low effort in a Claude Message Batch, a group of Messages API requests processed asynchronously, is chosen request by request. A Python program that wants every entry to run at low effort writes the setting into the parameters of each entry, for instance inside a list comprehension. The argument that carries it is `output_config={"effort": "low"}`, passed to `MessageCreateParamsNonStreaming` along with `model`, `max_tokens` and `messages`.

```python
batch = client.messages.batches.create(
    requests=[
        Request(
            custom_id=f"classify-{i}",
            params=MessageCreateParamsNonStreaming(
                model="claude-haiku-5-5",
                max_tokens=1024,
                output_config={"effort": "low"},
                messages=[{"role": "user", "content": prompt}]
            )
        )
        for i, prompt in enumerate(prompts)
    ]
)
```